Once a general ledger versus subledger break has been traced, its record says who owns it and what to do about it. Ownership goes to ops, reference-data, accounting or upstream-system, and the next step is monitor, adjust, raise-ticket or suppress.

```json
"owner": "ops | reference-data | accounting | upstream-system",
"action": "monitor | adjust | raise-ticket | suppress"
```

These are the `owner` and `action` fields in the JSON output of break-trace, a skill in the GL Reconciler agent plugin of Anthropic's `anthropics/financial-services` repository.